**Decision Guide: What Went Wrong in a Zoom Meeting SDK Session?**

Start from the symptom a user reports. The causes and fixes below are those given as possible in the Meeting SDK troubleshooting guide of the partner-built Zoom plugin for Claude.

**If the user cannot join,** read the error text. "Invalid signature" may mean a malformed or expired JWT, the token used as the signature, and it should be regenerated on the server. "Meeting not found" calls for confirming that the meeting exists, since the number may be invalid. "Wrong password" means the password does not match and should be checked. "Meeting locked" means the host locked it, so the user should contact the host.

**If the user joins but video fails,** match the picture to a cause. A black screen may follow denied permission, and the app should request camera permission. Video that never starts may mean another app is using the camera, so those apps should be closed. Poor quality suggests low bandwidth and a check of the network.

**If the problem is sound,** ask what the user experiences. A user who cannot hear may not have connected audio and needs to join audio. A user who is muted should have their mute state checked. Echo may come from a lack of echo cancellation, and headphones are the listed remedy.

**If none of these resolves it,** escalate in four steps. Collect the SDK logs, note the SDK version and platform, write down the steps that reproduce the problem, and contact Zoom Developer Support at https://devsupport.zoom.us/. The Zoom developer forum is at https://devforum.zoom.us/.